**The Claude Fable and Claude Opus lines: where classifier refusals are listed**

When a safety classifier, a check that runs on requests and responses, declines a Messages API request, Claude returns a refusal. It arrives with HTTP status 200 and `stop_reason` set to `refusal`, and it holds no answer or only part of one. The feature is marked Available rather than beta on every cloud route: Amazon Bedrock, Amazon Bedrock (bedrock-runtime), Claude Platform on AWS, both Claude Models on Google Cloud offerings (Anthropic managed and Google managed), and Microsoft Foundry under Anthropic or Azure hosting. What changes from route to route is the set of models named.

The Opus line shows a split by version. Claude Opus 5 and Claude Opus 5.5 appear on all of these platforms, a distinction that they share with just two other models, Claude Sonnet 5.5 and Claude Haiku 5.5. Claude Opus 5.6 reaches fewer lists: Amazon Bedrock (bedrock-runtime), Claude Platform on AWS, Claude Models on Google Cloud and Microsoft Foundry (hosted on Anthropic). Amazon Bedrock and Microsoft Foundry (hosted on Azure) omit it.

In the Fable line, Claude Fable 5.2 follows exactly the pattern of Claude Opus 5.6, with the same four inclusions and the same two gaps. Claude Fable 5.1 and Claude Fable 5 go one platform further, because Amazon Bedrock names them too. That leaves Microsoft Foundry (hosted on Azure) as the single place where those two are absent, so no Fable version appears on its list at all.